**Q: Claude Code on Bedrock. My `PostToolUse` hook sometimes gets a success with no output for long commands while subagents are running. Cause?**

The command probably moved to the background. Claude Code 2.1.352 (December 17, 2026) changed commands over a minute old to move to the background when a subagent has a message. This applied on Bedrock, Vertex and Foundry, or with telemetry off, but not in `claude -p` or on self-hosted runners.

For a command moved this way, `PostToolUse` hooks see an empty success with no output. One setting avoids that:

```
CLAUDE_CODE_DISABLE_BACKGROUND_TASKS=1
```

It comes at a cost: the variable turns off all background tasks, not only this case.